Adding a skill (a modular package that extends Claude's capabilities) to a Claude Code plugin can be done in eight stages. An author first understands the use cases and plans the resources, then creates the directory structure, writes the SKILL.md file and adds the resources. The work finishes with validating, testing and iterating. This sequence is the implementation workflow given by skill-development, one of the seven skills in the plugin-dev plugin in the anthropics/claude-plugins-official repository.